**Questions and answers: what the Epilepsy Foundation learned from working with Claude**

These answers summarize what David-Alexandre Jost, Chief Technology and Innovations Officer of the Epilepsy Foundation, told Anthropic. Sage is the Foundation's Claude-powered AI epilepsy assistant, and its knowledge base is the Foundation's medically reviewed content.

**Does every behavior of Sage have to be written into a prompt?**
Jost said it does not. The team saw Sage doing things it had never programmed, dug deeper, and found those behaviors baked into the content it had ingested. His conclusion was that a lot of what the agent needs is already in the knowledge base.

**What kind of behavior appeared this way?**
Sage began to offer practical guidance of the sort found in the Foundation's lifestyle articles. Jost's examples were how to handle a situation at school and how to make the most of a few minutes with a neurologist.

**Why does the Foundation lack many of the usual analytics for Sage?**
Sessions are anonymous, so people are not followed from one visit to the next.

**What did Jost do about that gap?**
He used Claude Opus to write a weekly report on the behaviors seen inside Sage. He called it "a real eye-opener," because the Foundation could finally do this kind of analysis at scale.

**Was speed the only benefit when he wrote the AWS Imagine grant with Claude?**
No. The submission came together in a single day, but Jost also valued how that day was spent: on shaping a strong story about Sage rather than staring at a blank page.

**What happened to the lessons from the grant?**
Jost said there were a lot of them and that he was taking them back to the Foundation's core and development teams, so that more people could work the same way.